A Claude Enterprise organization with more members than fit in one response needs several HTTP calls to see them all, and the same goes for a long list of increase requests. Each Spend Limits API response from `GET /v1/organizations/spend_limits/effective` or `GET /v1/organizations/spend_limit_increase_requests` returns up to `limit` rows and a token for continuing. The token is opaque, so it goes back unmodified as `page`. A `null` token marks the end of the listing. That token is the `next_page` field.